**A staff-only web page and its API key**

A developer at a furniture wholesaler built a small page where colleagues paste product notes and get catalog descriptions back from Claude. To avoid running a server, he put the API key in the page's JavaScript, reasoning that only employees know the address.

The Claude API should be called from his own back end, and this holds for internal tools too. Anyone able to open the webpage can copy a credential out of its code, and can then use it for anything that the credential permits, well beyond writing catalog text.

The fix is to move the call to a server: the page sends the notes to his back end, which holds the key and calls Claude. With the Anthropic TypeScript SDK (`@anthropic-ai/sdk`), the server creates the client as follows:

```typescript
const client = new Anthropic({
  apiKey: process.env["ANTHROPIC_API_KEY"]
});
```

The SDK disables browser support by default to avoid exposing credentials.